A VP of engineering at a logistics company has watched her developers hand most of their typing to AI coding agents. She wants to hear from someone who has run a team through that shift and changed how the team is organized, not only which tools it uses.

One first-hand account comes from Fiona Fung, Director of Engineering for Claude Code and Claude Cowork. At Code w/ Claude SF 2026, Fung walked through how the Claude Code team's processes and structure changed once agentic coding became the default way of working. Her account, published on claude.com as "Running an AI-native engineering org," covers the norms the team rewrote for planning, context gathering, code review and team makeup. It also describes how the team rolled those norms out and which numbers Fung suggests leaders track.